**Claude Code in VS Code: links to Claude addresses**

Claude Code in VS Code treats some links in Claude's replies differently from ordinary links. Claude Code 2.1.319 (November 6, 2026) changed links that point at Claude sign-in, connector or API addresses so that they show as text with the address. They no longer open in the browser.